An organization might run Amazon Bedrock inference in `us-west-2` while its IAM Identity Center home region is `us-east-1`. Claude Desktop on 3P (third-party inference) keeps these two regions in different string settings. The Identity Center home region goes in `inferenceBedrockSsoRegion`, which has existed since version 1.6259.0. The region of the Bedrock runtime endpoint goes in `inferenceBedrockRegion`, supported since version 1.2581.0.